Anthropic's Swift package for Apple's Foundation Models framework, released in beta on June 9, 2026, adds Claude to the framework as a server-side `LanguageModel`. An app calls Claude through `LanguageModelSession`, the same API it uses for Apple's on-device model. The package works on iOS 27, macOS 27, visionOS 27, and watchOS 27 (beta).